The `effort` field inside `output_config` on a Claude Messages API request governs how many tokens Claude spends, and when tools are in play it reaches the tool calls themselves as well as the explanations around them. On models that support effort, such as Claude Opus 5.6 and Claude Sonnet 5.5, lower levels tend to produce fewer tool calls and to merge several operations into one call. Higher levels might produce more calls. These are tendencies, so no effort level fixes an exact number of calls.